The growth-pulse skill in Anthropic's Small Business plugin treats a Mailchimp expired-login or authorization error as connector health, not missing data. Claude is to write in the appendix "Mailchimp: connection needs to be re-authorized — reconnect it in Connectors and rerun," and then continue the pulse without the email views. One check comes first: the error may have come from the plugin's own registration, `small-business:intuit-mailchimp`, while the owner's Mailchimp entry is live. If the owner's entry works, Claude is to use it and say nothing about reconnecting.